In Claude Code, Claude can make small edits to an artifact's local file while publishing it, and it can answer comments sent to it without being prompted. Each behavior has its own environment variable. The edits during publishing stop with `CLAUDE_CODE_ARTIFACT_PUBLISH_EDITS` at `0`, on v2.1.300 or later. The unprompted replies stop with `CLAUDE_CODE_ARTIFACT_COMMENTS_AUTOREACT` at `0`, on v2.1.228 or later. Both can go in a `settings.json` file:

```json
{
  "env": {
    "CLAUDE_CODE_ARTIFACT_PUBLISH_EDITS": "0",
    "CLAUDE_CODE_ARTIFACT_COMMENTS_AUTOREACT": "0"
  }
}
```